An engineer on a design team maintains a brainstorming app for Zoom. It reads the room's identifier once at startup, and after participants are reassigned to different groups, their ideas land on the wrong list. The stored value is stale, because `meetingUUID` is unique per room and changes on a move to a breakout room.

A Zoom App gets the current room's UUID with `const { meetingUUID } = await zoomSdk.getMeetingUUID()`. The example in the Zoom plugin for Claude calls it again inside the handler for `onBreakoutRoomChange`, the event fired when a user moves between rooms, and then re-initializes room-specific state:

```javascript
zoomSdk.addEventListener('onBreakoutRoomChange', async (event) => {
  const { meetingUUID: newUUID } = await zoomSdk.getMeetingUUID();
  await loadRoomState(newUUID);
});
```

The destructuring renames the fresh value to `newUUID`, which is passed to `loadRoomState` to load the data for the room just entered.